A marketing agency labels Claude work by client. Some work happens in claude.ai Projects, and some in standalone chats. The account director wants one token report per client and is puzzled by a row whose client value is null.

She is grouping by `tags.claude_apps[client]` on the Claude API's beta endpoint `GET /v1/organizations/analytics/usage`. A `tags.claude_apps[<key>]` tag shows the chat or session's own value for usage with no `claude_project_id`. For usage in a Project, it shows the Project's value, which is null if the Project has no value for the key. A value set on a chat or session while it is in that Project may or may not count, so the dependable fix is to set the value on the Project.

Tag grouping returns a 400 for a parent organization's key or where the organization can't use these tags. The endpoint needs a `read:analytics` or Admin API key and refuses HIPAA-readiness organizations.